A tester at an online pharmacy has finished checking the login screen by hand. It worked, and she wants Claude to record that one check as successful in the current round of testing.

The testdino-manual-runs skill in the TestDino plugin sets a two-step order for this. It tells Claude to call `list_run_test_cases` before changing any individual case in a run. After that, Claude uses `update_run_test_case`, the tool that assigns a case, changes its result or updates its elapsed time.

Her request could be worded like one of the skill's examples:

```text
mark TC-156 as passed in RUN-12
```

Following the skill, Claude lists the cases in run `RUN-12` first, then updates case `TC-156` with the result `passed`. The same listing step comes first if she later wants to hand the case to a colleague or adjust its elapsed time.